**Q: I thought Claude Code always asks before opening a website. Mine just fetched a page in VS Code without asking. Is something misconfigured?**

Probably not, because prompting depends on the permission mode. Terminal and VS Code sessions of Claude Code start in auto mode by default. In auto mode, WebFetch, the tool that looks things up on web pages, shows no prompt before a fetch. A classifier reviews the fetch instead, and it can block it. The exception is a domain matched by an `ask` permission rule, which still prompts.

In Manual and `acceptEdits` modes, Claude Code asks for your permission before fetching. Even there, it skips the prompt for domains you've approved with an allow rule and for a built-in set of preapproved documentation domains.